After a long afternoon with Claude Code, a graduate student needs to find a prompt she wrote hours earlier. Her mouse wheel scrolls too slowly, and in VS Code she has just closed the wrong session tab.

Claude Code 2.1.139 added a fix for each annoyance. The `/scroll-speed` command tunes mouse wheel scroll speed and shows a live preview while she adjusts it. The transcript view gained navigation keys:

- `?` shows keyboard shortcuts.
- `{` and `}` jump between user prompts.
- `v` toggles the shortcut panel.

With the brace keys she can step from prompt to prompt until she reaches the one she wants. In VS Code, Cmd/Ctrl+Shift+T reopens the most recently closed session tab. That shortcut is configurable via `claudeCode.enableReopenClosedSessionShortcut`.